Primary owner and organization owner are the claude.ai roles that can create a Compliance Access Key, the Claude Enterprise credential for the Compliance API. They do so on the **API** page under **Organization settings**. If that page is not visible, or the compliance scopes are unavailable during key creation, there are two possible causes: the signed-in role cannot create these keys, or the Compliance API has not been enabled for the organization.